**What an MCP tool with no behavior flags is assumed to be**

Siobhan is writing a Model Context Protocol (MCP) client for an accounting team's tooling. Many tool definitions arrive with nothing said about side effects, and her first draft treats every missing flag as `false`.

That draft gets two of four wrong. The flags belong to `ToolAnnotations`, the optional `annotations` object on a tool, and MCP specification version 2026-07-28 gives each boolean its own default:

```json
{
  "readOnlyHint": false,
  "destructiveHint": true,
  "idempotentHint": false,
  "openWorldHint": true
}
```

A tool that omits them is therefore described as possibly modifying its environment, possibly destructive, not idempotent (repeat calls may have further effects) and open-world (it may interact with external entities). Siobhan should fill in missing values with these defaults. Explicit values are still only hints, and those from untrusted servers should never drive tool use decisions.